**Q: Claude Code stopped partway through an answer and showed "API Error: Output blocked by content filtering policy". What happened, and how do I get going again?**

The API's output content filter stopped the response Claude was generating. Claude Code is passing along wording that comes from the API itself:

```text
API Error: Output blocked by content filtering policy
```

You have two ways forward. The quickest is to rephrase your last message or approach the task differently. If you would rather back up, press Esc twice or run `/rewind`. Either one lets you step back to a checkpoint from before the turn that triggered the block, and you can continue from that earlier point.